**Do I need to pick Chat or Cowork before I start typing?**

*I never know up front whether something is a chat question or a Cowork job. Do I have to decide first?*

Not if your account has the unified Claude experience. In that setup, chat and Claude Cowork share one conversation, so there is no choice to make before you begin a task. You open Claude, describe what you want, and the conversation covers both kinds of work. The unified experience is offered on Pro, Max, and Ultra plans, and on Team and Enterprise plans where the **Chat and Cowork unified** setting is turned on. If your message box still shows separate **Chat** and **Cowork** options, your account hasn't moved over yet, and you still pick one.